**`idle` alone doesn't end the cleanup loop**

Reading `idle` on a session is half of the test when you end unfinished turns on a self-hosted Claude Managed Agents server. The other half is in the events: either no `session.thread_status_running` event came after your last interrupt, or the newest `session.status_idle` event shows `stop_reason.type` equal to `budget_reached`. If neither holds, go around again. Closing open tool calls can let the agent take up an earlier message and call tools, which is why several `user.interrupt` events may be needed.